Handling sensitive financial information makes it essential to keep all data processing inside existing security boundaries, said Jin Shao, a software engineer at Brex, in an Anthropic case study. Brex achieves that, and uses AWS IAM for access control, by running Claude in Amazon Bedrock. Shao called the setup "a natural extension that maintained our security posture," since Brex's services and databases are already hosted on Amazon Web Services (AWS).